**Claude for commerce: an overview**

Claude for commerce is an Anthropic offering for companies that sell to consumers. According to its page on claude.com, it helps retail, travel, telecom, and entertainment companies build and deploy two kinds of AI agent, consumer agents and merchant agents. The agents live in the company's own app and connect to the company's own systems, and Anthropic puts the time to deploy them at weeks.

At the center of the offering is an open blueprint for commerce agents on Claude. Anthropic describes it as its best practices from commerce teams gathered into one forkable repository. That repository has three parts: two agents (one consumer, one merchant), four vertical implementations, and a Claude Code plugin that wires the blueprint to a company's own catalog.

Although a consumer agent faces customers and a merchant agent is internal, the blueprint does not treat them as separate designs. Both use the same architecture, tools, and setup, with a presentation layer for customer-facing and internal agents alike. Teams then pick the skills that they need, tuned to their industry.

Anthropic also states the limits of its own role. In its words, "Claude is your intelligence layer, not a storefront or checkout." The company says that it is not interested in owning catalogs, supply chain, or the last mile. It adds that there is no advertising or paid placement of Claude in any agent that a company builds.